**Q: What criteria did ChatPlace use to pick its model provider, and where did the alternatives fall short?**

ChatPlace, an AI growth platform for Instagram creators, tested multiple providers and decided on three capabilities: conversational authenticity, multi-step workflow execution, and context across long sessions. It settled on Claude Opus, Sonnet and Haiku. According to Anthropic's case study, the other models lost context mid-sequence in agentic workflows, where a model carries out a chain of steps, or degraded over long conversations, while Claude held across all three capabilities. The case study doesn't name the versions tested, but it lists the models in ChatPlace's architecture as Claude Sonnet 4.6, Claude Haiku 4.5 and Claude Opus 4.7.